What a given spend cap applies to is recorded on the cap itself in the Claude platform's organization API. The record comes in several variants, among them `SpendLimitUserScope`, `SpendLimitSeatTierScope` and `SpendLimitRBACGroupScope`, and every variant holds the identifier of the thing it covers. Code that reads a limit distinguishes the variants by their `type`, since together they form a tagged union. This union is the `scope` field of the `SpendLimit` object.